**My mcp-registry-auth file is up at /.well-known/. Now how do I actually log in with my local key? Does it depend on the key type?**

It does. For an Ed25519 key in `key.pem` (OpenSSL 3.0 or later):

```bash
PRIVATE_KEY="$(openssl pkey -in key.pem -noout -text | grep -A3 "priv:" | tail -n +2 | tr -d ' :\n')"
mcp-publisher login http --domain "${MY_DOMAIN}" --private-key "${PRIVATE_KEY}"
```

For an ECDSA P-384 key, switch to `openssl ec` and add the algorithm flag:

```bash
PRIVATE_KEY="$(openssl ec -in key.pem -noout -text | grep -A4 "priv:" | tail -n +2 | tr -d ' :\n')"
mcp-publisher login http --algorithm ecdsap384 --domain "${MY_DOMAIN}" --private-key "${PRIVATE_KEY}"
```

Set `MY_DOMAIN` to the domain serving the file. The extraction pipelines match the ones for DNS login to the official MCP Registry (in preview); only `http` replaces `dns`.